**I tuned our Claude API workload on an eval and kept five changes. How do I find out what each one contributes?**

Remove each kept change once and measure what moves. In a measured latency-optimization search, where many changes are weighed on an eval, you run these removals in the same passes as each chosen result. A pass runs a set of configurations over the same tasks, interleaved, with the baseline (your current setup) always among them. Prompt caching gets removed once like any other kept change. Sweep settings count too: if the result changed the model, effort, thinking or fast mode, you remove that change by setting it back to the baseline's value.